Repeated actions are the risk with dynamic workflows when you restore a self-hosted Claude Managed Agents backup taken on 0.20.0 or later. Every run that was still open at backup time gets resumed by the server, so it may redo things it has already done. Decide which runs shouldn't carry on, and end them while no server is running. The tool for listing and ending them is `cma-server sched`, and the documentation shipped in the new release's archive explains how to use it.